"Not found by search" and "does not exist" are different claims, and after a search with a possibly incomplete tool only the first has been earned. The Claude for Manufacturing plugin from Anthropic gives SharePoint search as a tool that under-reports. Its skills then have two options: list the folder's contents directly, or use the weaker wording. Any assertion that something is missing also has to show the precise filter or query that came back empty. These instructions come from the plugin's shared file `computed-figures.md`.